**Q: A coworker told me the Claude on Google Cloud course has one exam at the very end and that's it. Is that right, and do I get anything to show for finishing?**

Your coworker is counting only the last one. The Claude Academy course "Claude on Google Cloud" contains nine quizzes. Each of its eight topic modules closes with its own quiz, from "Quiz on accessing Claude with the API" through "Quiz on agents and workflows", and a separate final assessment quiz comes after them as the ninth. As for something to show, the course has a completion badge, listed after the final assessment.